Admins and security teams who need to move their organization to unified Claude, ahead of the deprecation of the separate chat and Cowork experience, can find migration guidance in an on-demand Anthropic webinar. Anthropic says that attendees will leave knowing "exactly how to make the switch." The webinar is titled "Unified Claude: Security and admins Q&A session".